Priya is building a Windows desktop app for online language tutoring. Her code can join a Zoom session, but the app has no way to hear when something happens, such as a student arriving or a chat message coming in.

The Zoom Video SDK for Windows delivers such events through `IZoomVideoSDKDelegate`, its C++ callback interface. According to the Windows API reference in the partner-built Zoom plugin of Anthropic's knowledge-work-plugins repository, every method in it is pure virtual, declared as `virtual void ... = 0`. Priya therefore writes a class that derives from the interface and implements all of its methods, then registers an instance with `addListener` on the main `IZoomVideoSDK` object, which `CreateZoomVideoSDKObj()` returns.

```cpp
// In IZoomVideoSDK
virtual void addListener(IZoomVideoSDKDelegate* listener) = 0;
virtual void removeListener(IZoomVideoSDKDelegate* listener) = 0;

// One of the callbacks in IZoomVideoSDKDelegate
virtual void onSessionJoin() = 0;
```